**Q: What goes into the `CLAUDE.md` that Anthropic's productivity plugin writes, and how long is it?**

A: The plugin's `start` skill has Claude write `CLAUDE.md` as working memory of about 50–80 lines when it bootstraps memory on the first run. The template has five sections: Me, People, Terms, Projects and Preferences.

```markdown
# Memory

## Me
[Name], [Role] on [Team].

## People
| Who | Role |
|---|---|
| **[Nickname]** | [Full Name], [role] |

## Terms
| Term | Meaning |
|---|---|
| [acronym] | [expansion] |

## Projects
| Name | What |
|---|---|
| **[Codename]** | [description] |

## Preferences
- [preferences discovered]
```

People are listed by nickname with full name and role, terms pair an acronym with its expansion, and projects pair a codename with a description.